**Worked Example: From a Metal Part Image to a STEP File with Claude**

A team is building a web app on the Claude API. Users drag and drop an image of a metal part, and the app produces a STEP file, which is an industry standard for 3D models.

The team picks a workflow, meaning a series of calls to Claude that solves a specific problem through steps determined in advance. The app is a perfect candidate for one because the developers already know fairly well what should happen to an uploaded image, and they can express it in code as a predefined sequence.

The image-to-CAD workflow has four steps:

1. **Describe.** The app feeds the image into Claude and asks it to describe the object.
2. **Model.** Working from that description, Claude is asked to model the object with the CadQuery library.
3. **Render.** A rendering is created.
4. **Grade.** Claude is asked to grade the rendering against the original image.

When grading turns up issues, the workflow goes back to step 2, the modeling step, so that they can be fixed. When the rendering passes, the workflow is done.

This design is an instance of the evaluator-optimizer pattern, in which one part of a workflow creates output and another part judges it. The creating part is called the producer, and here it is Claude using CadQuery to model the part and create a rendering. The judging happens in step 4, where Claude compares the rendering with the image that the user supplied.